The MCP tunnel stack in Claude Enterprise, the set of components you deploy so that Claude can reach your MCP servers, has two network requirements: DNS and a defined list of outbound connections. It needs no inbound firewall rules. The outbound list covers the tunnel client (`tunnel-client`), the setup component (`setup`), the stack's proxy (`mcp-proxy`), the install tools, and cosign verification.